Anthropic's sales plugin in the knowledge-work-plugins repository draws on different connected tools for each task. Call summaries and follow-up use the call recorder, email, CRM and chat. Pipeline review, forecasts and CRM updates use the CRM. Account research uses data enrichment and the CRM. Call prep uses calendar, CRM, email and call recorder. Outreach drafting uses email, CRM and sales engagement tools, and meeting booking uses calendar and CRM.